# Decision Guide: What a Mail-Reading Skill Should Report

A skill that reads Gmail in Anthropic's Small Business plugin has to decide when a zero is true, when it is false, and when a message demands attention. The plugin's Gmail inbox traps guide settles each case.

**Did a label search return nothing?** Check the label with `list_labels`, which reports how many messages it holds. If it shows messages, the query is wrong and the inbox is not empty. One empty label search never justifies a report of "no messages."

**Is the number in hand a raw thread count?** Then it is not inquiry volume and must not be presented as such. Before anything counts as inbound human mail, remove storefront and processor senders, and after them bulk and transactional senders such as `no-reply`, `noreply`, `notifications@`, `store+`, `learn@` and `ads-`.

**Did filtering leave nothing?** Here zero is the honest answer, and the skill states it plainly. The guide records one inbox in which 201 inbound threads over fourteen days held no human correspondence at all. The real inquiries there were filed under the `Leads` label, not loose in the inbox.

**Is the message a payment-detail change?** This is the wire-fraud case, which `inbox-manager` handles separately. The skill surfaces it loudly and undrafted instead of suppressing it, since a fraudulent wire request is something the owner must see.

**Is the message a one-time password?** The treatment reverses. Nobody but the owner should see such a code, so the skill stays silent about its contents.

The two zeros call for different responses: a single empty label search needs a cross-check, while an empty set after both sender filters is reported as zero.